**`limit`: 1 to 1,000, default 20**

`limit` is the page size of Claude's beta Usage and Cost Analytics API, measured in rows. It accepts 1 to 1,000 and defaults to 20. How many pages a report needs therefore depends on how many combinations have data. On the cost endpoint, `limit` doesn't apply to the `cost_type` and `token_type` splits, so a page there can hold more rows. In the legacy Usage and Cost API, the same parameter counted time buckets per page.